**CA fingerprints: one per install of the tunnel**

The CA fingerprint identifies which certificate authority (CA) an install of a Claude Enterprise MCP tunnel uses. Before any revocation it is printed for every install, stopped ones included, along with any that share a cluster or host. On Helm, the command takes each install's own name and cluster context. On Docker Compose, it runs from each install's own deployment directory. An added Docker Compose host uses the CA of its first host. With a research preview tunnel, release 3.0.0 or later is required for these steps.